`spend_summary`, a nullable field returned with a spend limit increase request in the Claude API (beta), is a per-member row of the effective-limit report served by `GET /spend_limits/effective`. Its `amount` is the member's effective limit in the minor unit of `currency` (cents for USD). A `null` amount means that no limit applies for that row's `period`. Each period resolves independently, so a different period may still cap the member.